File names in a veterinary chain's transcript export were meant to begin with the author's email address. Every file is instead called `null-…json`, including sessions by people who are at their desks today.

The export reads `session.user.email_address` from the Compliance API's local session messages endpoint (Claude Enterprise organizations). That endpoint does not resolve email addresses, so the field is always `null` there and does not indicate a deleted account. The usable link is `user.id`. Join it against the local session list endpoint or the retrieve endpoint:

```bash
curl --fail-with-body -sS \
  "https://api.anthropic.com/v1/compliance/apps/sessions/local/clls_01HxKpLmNoPqRsTuVwXyZaBc" \
  -H "x-api-key: $ANTHROPIC_COMPLIANCE_ACCESS_KEY" \
  -H "anthropic-version: 2026-10-21"
```

On those two endpoints a `null` email does carry meaning: the account was deleted, or the user is no longer a member of an organization that the key can read.